During code review, a C++ veteran at a conferencing-hardware firm notices that a colleague's shutdown routine never frees the object that receives meeting video frames, and she suspects a leak. In the Zoom Windows Meeting SDK the omission is correct. That object is the renderer delegate, the implementation of `IZoomSDKRendererDelegate` whose `onRawDataFrameReceived()` method gets each frame, and the SDK deletes it automatically. The app must not call `delete` on it. According to the Zoom plugin's raw video capture guide, cleanup only clears the pointers:

```cpp
// Renderer delegate is automatically deleted by SDK
// Don't call delete on videoDelegate yourself!

// Just null out the pointer
videoHelper = nullptr;
videoDelegate = nullptr;
```

The reviewer should confirm that both `videoHelper` and `videoDelegate` are set to `nullptr` and that no `delete videoDelegate` appears.